**What `● REC · tap to send` means in Claude Code**

A footer reading `● REC · tap to send` in the Claude Code CLI shows that voice dictation is recording speech and that the next tap of `Space` will stop it. To reach that state, a user signed in with a Claude.ai account leaves the prompt input empty and taps `Space` once. This start-and-stop behavior belongs to tap mode, which is turned on with this command:

```
/voice tap
```